Microsoft Foundry and Claude Models on Google Cloud (Google managed) support web domain restrictions through the Messages API, with Available status and for all models. A request there can set `allowed_domains` or `blocked_domains` on the `web_search` or `web_fetch` tool to control which hosts Claude reaches. For these two platforms, Managed Agents is not listed as supporting the feature. The Anthropic managed offering on Google Cloud is a separate case, with Managed Agents support listed in Beta.